**Q: Someone told me `denyRead: ["/"]` in srt on Linux still leaves `/proc`, `/dev` and `/sys` alone. True? And what about `/bin` when it's a symlink?**

True. On Linux, Anthropic Sandbox Runtime (srt) applies `denyRead: ["/"]` by denying each directory in `/`, setting aside `/proc`, `/dev` and `/sys`. A symlink at the top level, such as `/bin` or `/lib` on a usr-merged system, receives no mount of its own. It needs none, because what the link leads to is already denied together with the directory that holds it.

```json
{
  "filesystem": {
    "denyRead": ["/"]
  }
}
```